**Reference card: Claude context editing by model family and platform**

Context editing clears tool results or thinking blocks from a growing conversation history. It is in beta, and requests enable it with the header `context-management-2025-06-27`.

**Platforms (beta on each):** Microsoft Foundry; Claude Models on Google Cloud, both Google managed and Anthropic managed; Claude Platform on AWS; Amazon Bedrock, including bedrock-runtime; and the Claude API.

**Data retention:** the feature is eligible for zero data retention (ZDR), and restrictions apply to Covered Models. Tool use clearing and thinking clearing edits are applied in real time.

**Supported models**

| Family | Model IDs |
| --- | --- |
| Haiku | `claude-haiku-4-5-20251001`, `claude-haiku-5-5` |
| Sonnet | `claude-sonnet-4-6`, `claude-sonnet-5`, `claude-sonnet-5-5`, `claude-sonnet-5-6` |
| Opus | `claude-opus-4-5-20251101`, `claude-opus-4-6`, `claude-opus-4-7`, `claude-opus-4-8`, `claude-opus-5`, `claude-opus-5-5`, `claude-opus-5-6` |
| Mythos | `claude-mythos-preview`, `claude-mythos-5`, `claude-mythos-5-1`, `claude-mythos-5-2` |
| Fable | `claude-fable-5`, `claude-fable-5-1`, `claude-fable-5-2` |

**Default treatment of earlier thinking.** These defaults hold when a request leaves out the thinking block clearing strategy, `clear_thinking_20251015`.

- Haiku: Claude Haiku 4.5 and earlier retain thinking for the in-progress turn only. Claude Haiku 5.5 and later retain all of it.
- Sonnet: Claude Sonnet 4.5 and earlier are limited to the in-progress turn. Claude Sonnet 4.6 and later retain all prior thinking.
- Opus: Claude Opus 4.1 and earlier are limited to the in-progress turn. Claude Opus 4.5 and later retain all prior thinking.
- Fable and Mythos: every model retains all prior thinking.

An application that calls more than one model class should include `clear_thinking_20251015` and state `keep` explicitly instead of depending on these defaults.